A game studio's internal tool lets writers pick which Claude model runs a quest-drafting agent while they watch its output arrive. The developer needs the dropdown to list only models that work with live session updates.

Those updates come from session event streaming in Claude Managed Agents (beta, header `managed-agents-2026-04-01`). It supports these models, grouped by family:

- Fable: `claude-fable-5-2`, `claude-fable-5-1`, `claude-fable-5`
- Mythos: `claude-mythos-5-2`, `claude-mythos-5-1`, `claude-mythos-5`, `claude-mythos-preview`
- Opus: `claude-opus-5-6`, `claude-opus-5-5`, `claude-opus-5`, `claude-opus-4-8`, `claude-opus-4-7`, `claude-opus-4-6`, `claude-opus-4-5-20251101`
- Sonnet: `claude-sonnet-5-6`, `claude-sonnet-5-5`, `claude-sonnet-5`, `claude-sonnet-4-6`
- Haiku: `claude-haiku-5-5`, `claude-haiku-4-5-20251001`

The developer can fill the dropdown from these twenty identifiers. Two of them carry a date suffix, `claude-haiku-4-5-20251001` and `claude-opus-4-5-20251101`, and the suffix is part of the identifier as listed.